**Lifetimes and one-time values in workload authorization grants**

Several credentials pass through an OAuth authorization server that accepts workload authorization grants from a self-hosted Claude Managed Agents deployment, and each has its own rule about how long it is good for or how often it can be used.

The grant itself is a JSON Web Token that the deployment signs. It travels under the JWT bearer grant type from RFC 7523, alongside the `resource` and `scope` parameters, and its `typ` header, `oauth-wag+jwt`, follows the Workload Authorization Grant draft specification. The server rejects a grant whose `exp` has passed, and it rejects one whose `jti` it has seen before. It also requires its own issuer URL in `aud`.

The signing keys change hands through the operator, who supplies the deployment's issuer URL and the key set at its `jwks_uri`. A grant's signature has to be `RS256`, `ES256`, `ES384`, or `ES512` under the key set trusted for `iss`. Five minutes is the longest that a fetched key set can be kept. A pasted key set has a different rule: the administrator swaps in each whole new set at once, and does so in any registered client as well.

A client assertion exists only where the server requires a client. That client uses `private_key_jwt` under the same key set and is limited to this one grant type. Its assertion has an `exp` 150 seconds after its `iat`, and each `jti` is accepted a single time.

The access token that the server returns is a short-lived bearer token, and no refresh token accompanies it. Its audience is one that only the MCP server named in `resource` accepts.